Roughly 60,000 employees a day is the usage figure that Sanofi reports for its Claude-powered internal assistant. Those users work in R&D, HR, engineering and every other business unit of the company. By Sanofi's account, nothing it has deployed before was adopted as quickly, and Claude's models have consistently been the best choice for its highest-value work. Sanofi calls Claude "the connective tissue across Sanofi." The assistant is named Concierge, and the statement appears on Anthropic's Claude for Life Science Teams page.